**Q: I added a marketplace to Claude Code with the `owner/repo` shorthand and assumed that meant HTTPS, but the errors mention SSH. Can I force HTTPS?**

The shorthand doesn't always mean HTTPS. By default, Claude Code clones a GitHub `owner/repo` marketplace, such as `anthropics/claude-plugins-official`, over SSH when an SSH key for GitHub looks configured. If that clone fails, it falls back to HTTPS.

To skip the SSH attempt, set this environment variable:

```shell
CLAUDE_CODE_PLUGIN_PREFER_HTTPS=1
```

Claude Code turns off git's prompts when cloning, so if the HTTPS clone needs authentication, your git credential helper must already hold a token. For GitHub, `gh auth login` and `gh auth setup-git` set that up.